**Only one of our five organization webhook endpoints has values encrypted with our own key. If that key becomes unusable, the other four are unaffected, right?**

Only partly. With organization webhooks (beta on the Claude API), an endpoint depends on the default workspace's customer-managed encryption key once the key encrypts any of its values. While Anthropic can't use the key, the failures spread like this:

- Deliveries of every event type fail for the dependent endpoint.
- Get and delete requests fail for the dependent endpoint.
- List requests fail for all endpoints, because a single dependent endpoint is enough.
- Create, update, and replace-secret requests usually fail for all endpoints.

So you lose listing entirely, and you usually can't update the other four, replace their signing secrets, or add a new endpoint. These requests usually return a `500` error.